A logistics developer, Tomasz, wants his Claude API agent to know how much of its 60 seconds is gone. In his loop the newest user message usually holds tool results, and he isn't sure where a time note belongs. This Python pattern covers both cases: when the last block is a `tool_result`, the elapsed time is appended to that block's content, and otherwise it goes in as a new text block.

```python
def add_clock(message, seconds):
    clock, last = f"elapsed {seconds:.0f}s / {TIME_LIMIT}s", message["content"][-1]
    if last["type"] == "tool_result":
        last["content"] += f"\n\n{clock}"
    else:
        message["content"].append({"type": "text", "text": clock})

task_start = time.perf_counter()
while True:
    add_clock(history[-1], time.perf_counter() - task_start)  # the newest message only
    ...
```

Here `history` is the message list and `TIME_LIMIT` is the limit in seconds. Only `history[-1]` is changed, so the cached prefix still matches. Tomasz still needs a timeout in code in case the model ignores the clock.